Marisol runs a small tutoring business and wants video lessons to open inside the Mac desktop app her contractor built. She uses Claude with the Zoom plugin, found in the partner-built folder of Anthropic's knowledge-work-plugins repository on GitHub, and wants to know where the plugin sends questions about Zoom meetings on Macs.

The answer is a short file titled "Meeting SDK (macOS) Pointers", kept at `skills/meeting-sdk/references/macos.md` inside the plugin. It describes itself as a stable pointer for macOS Meeting SDK questions, meaning questions about Zoom's Meeting software development kit on Apple's desktop system. Under "Start here" it gives one destination:

```
../macos/SKILL.md
```

Her Mac questions therefore begin at that macOS skill file. The routing fits the plugin's stated aim of reaching the right Zoom references without making the user read the whole doc tree first.